An engineering team lead doubts that a chat assistant can handle anything beyond simple automations. Before trying one, he wants to know whether its makers have used it on a complicated job of their own.

n8n reported such a case for its AI Workflow Builder, the Claude-powered chat tool that assembles workflows out of nodes, the pieces that are connected and configured to form an n8n automation. According to the Claude customer case study on n8n, the builder assembled a complex workflow for tracking engineering progress inside the company. It correctly used multiple form nodes on the first attempt.

JP van Oosten, Engineering Manager of n8n's AI team, attributed that result to the team's ongoing work on optimizing prompts for specific node types. It is a single internal example reported by n8n.